Stitching aerial photos into one survey map takes a land surveying firm's software half an hour. A subagent started the job through a custom tool, and the developer would like to send back "40% stitched" as a partial answer.

A partial answer isn't possible. In Claude Managed Agents with async tools (beta, header `managed-agents-2026-04-01`), a call has only one result, so a custom tool can't send progress while it runs. The `user.custom_tool_result` event is kept for the end of the job.

An update reaches the agent as a message instead: the client sends a `user.message` such as "The stitching for the north field is 40% done." The primary thread reads that message, even though a subagent made the call. The message leaves the call open, and the final result is still owed.